**JWKS URL for Claude Tag identity tokens**

The JWKS URL points to the JSON Web Key Set holding Anthropic's signing keys for Claude Tag identity tokens: `https://identity.anthropic.com/agents/jwks.json`, which the OIDC discovery document names in `jwks_uri`. Your authorization server must be able to reach `https://identity.anthropic.com` to fetch it. Accept ES256 only, and select the key by `kid`. When a token carries an unknown `kid`, refetch the JWKS before rejecting the token.